**One advisor prompt for every executor model?**

*We run a Claude Haiku 4.5 code-fixer and a `claude-opus-5-5` planning agent, both with the advisor tool. Can they share steering text?*

Better not. With the advisor tool (beta), the executor model doing the task consults a stronger advisor model mid-generation, and the right system prompt depends on that executor and its workload. Give the Haiku 4.5 code-fixer Anthropic's alternative Haiku block, which is meant for predominantly coding or write-task work. Leave the Opus agent alone at first, because Opus executors such as `claude-opus-5-5` typically consult the advisor at an appropriate rate without additional prompting. Anthropic's Opus checkpoint block belongs in that prompt only after you have seen Opus skip the advisor on tasks where a consult would have helped.